Release manager Hana wants to see from her shell which deployments finished in one region since she last looked. Her company's MCP (Model Context Protocol) server publishes an event type for completed deployments.

The `events/poll` method of the MCP Inspector CLI fetches them. It needs the 2026-07-28 protocol or later, which `--protocol-era modern` selects. `--event-name` picks the event type, `--event-arg` passes an argument, and `--cursor` passes the cursor that the previous poll returned:

```bash
mcp-inspector --cli https://example.com/mcp --protocol-era modern \
  --method events/poll --event-name deploy.completed \
  --event-arg region=us-west1 --cursor "$CURSOR"
```

The output has four parts. It prints the events, the `cursor` to pass back next time, `hasMore` and `nextPollMs`. `hasMore` tells Hana to poll again now, and `nextPollMs` tells her when to poll next.